Developers at Kofi's company connect Claude Code to all sorts of external tool servers, and he has approved just one: GitHub's. Approving it by name would be weak, since any user can call a server "github". The MCP allowlist in Claude Code managed settings can match on URL:

```json
{
  "allowedMcpServers": [
    { "serverUrl": "https://api.githubcopilot.com/*" }
  ],
  "allowManagedMcpServersOnly": true
}
```

With this `allowedMcpServers` entry in `managed-settings.json`, only the GitHub MCP server is allowed, and user-added servers that don't match the URL don't load. Kofi should warn his developers about one consequence: when the list contains only URL entries, every user-added stdio server is left unloaded as well. The second key, `allowManagedMcpServersOnly`, makes this managed list the only MCP allowlist that applies.